**Elicitation request of `type: "url"` (Managed Agents on Amazon Bedrock, beta)**

A `request` with `type: "url"` on an `agent.mcp_elicitation` event is a link the MCP server wants the person to open. The server writes both link and message, so treat them as untrusted. The service checks the link's form and host but not the destination page, and every AWS account shares that host. Display the whole link along with `mcp_server_name`. Fetch or open it only after the person chooses to, using a browser view that neither your application nor a model can read.